Each web tool of a Claude Managed Agents agent has its own switch, so disabling both fetch and search takes two entries. A general-purpose or open-ended job keeps them off, and `enabled` becomes true only if the described work needs the web. In PHP the entries go in `configs:` of `BetaManagedAgentsAgentToolset20260401Params::with()`, built from the beta classes `BetaManagedAgentsWebSearchToolConfigParams` and `BetaManagedAgentsWebFetchToolConfigParams`. Before Claude PHP SDK 1.0.0, most `::with()` calls also require `type:`.

```php
use Anthropic\Beta\Agents\BetaManagedAgentsAgentToolset20260401Params;
use Anthropic\Beta\Agents\BetaManagedAgentsWebFetchToolConfigParams;
use Anthropic\Beta\Agents\BetaManagedAgentsWebSearchToolConfigParams;

$noFetch = BetaManagedAgentsWebFetchToolConfigParams::with(enabled: false);
$noSearch = BetaManagedAgentsWebSearchToolConfigParams::with(enabled: false);

$toolset = BetaManagedAgentsAgentToolset20260401Params::with(
    configs: [$noFetch, $noSearch],
);
```